Suppose someone chats with Claude Fable 5.1 on claude.ai, or in one of the Claude apps, and wonders what prompt the model is working under there. That text is public. Anthropic publishes it as the Claude Fable 5.1 system prompt, and a reader can open it on Claude Platform at https://platform.claude.com/docs/en/release-notes/system-prompts/claude-fable-5-1.